Customers of a home-repair service show their broken appliances to agents over video from their phones, and the connection sometimes drops. The product owner wants a way for them to get back in, and he is collecting other ideas for the roadmap.

The `build-zoom-contact-center-app` skill, in the partner-built Zoom plugin of the anthropics/knowledge-work-plugins repository, lists his case among its high-level Zoom Contact Center scenarios: a rejoin flow for dropped video engagements on mobile. Two other scenarios on the list could go on his roadmap. One is campaign-driven channel selection among chat, ZVA, video and scheduled callback. The other is a Smart Embed CRM softphone with postMessage event contracts.

The skill points to `scenarios/high-level-scenarios.md` for details on all of these scenarios.